Which Claude model fits a given application depends on the use case. A team might be torn between Claude Sonnet 5.6, described as the best combination of speed and intelligence, and Claude Haiku 5.5, meant for high-volume, latency-sensitive tasks such as classification, extraction and routing. Setting criteria first and then selecting a model against them is the approach supported by the Claude Platform guide named Choosing a model.